**Q: An IAM cleanup flagged the grant that lets Cloud Storage use our Claude bucket's key. Looks unused to me, OK to revoke?**

No, that grant is needed. For customer-owned storage in Enterprise Frontier Safeguards (beta), the Terraform file `customer-bucket-setup-gcs.tf` creates a Cloud KMS key that encrypts your Google Cloud bucket, and your project's Cloud Storage service agent uses that key. Removing the key's grant to Cloud Storage would make the bucket's objects unreadable.

The same thing happens if you disable or destroy the key itself or its key versions. You also shouldn't change the bucket's default key. Like other changes to what the file created, that can lose data or end Anthropic's access to the bucket.